**Setup is done, yet nothing pops up**

An IT administrator named Gareth is helping a new hire whose iTerm2 alert options are already switched on. Claude Code finishes tasks while the new hire is away, and the screen still shows no pop-up.

Two checks remain when Claude Code desktop notifications fail to appear after setup. First, Gareth confirms that the terminal application has notification permission in the OS settings. Second, he asks whether the session runs inside tmux, where desktop notifications don't reach the outer terminal by default. If it does, he enables passthrough by adding this line to `~/.tmux.conf`:

```bash
set -g allow-passthrough on
```

He applies it with `tmux source-file ~/.tmux.conf` and restarts Claude Code. Before Claude Code v2.1.326, or inside tmux older than 3.3, which has no `allow-passthrough`, he sets `preferredNotifChannel` to `"iterm2"`, `"kitty"`, or `"ghostty"`, matching the terminal.